**Got a short prompt for non-generic front ends on Claude Opus 4.8?**

This snippet works well with Claude Opus 4.8:

```text
<frontend_aesthetics>
NEVER use generic AI-generated aesthetics like overused font families (Inter, Roboto, Arial, system fonts), cliched color schemes (particularly purple gradients on white or dark backgrounds), predictable layouts and component patterns, and cookie-cutter design that lacks context-specific character. Use unique fonts, cohesive colors and themes, and animations for effects and micro-interactions.
</frontend_aesthetics>
```

The opening sentence bans worn-out fonts, cliched palettes, predictable layouts, and cookie-cutter design. The closing one names what to use: unique fonts, cohesive colors and themes, and animation. Combine it with a technique for design variety, either specifying a concrete visual alternative or having Claude Opus 4.8 propose directions before building.